**How long is sealed data kept on the Anthropic-managed Google Cloud offering?**

*Our team just moved a workspace onto Claude Models on Google Cloud (Anthropic managed) and turned on Enterprise Frontier Safeguards. A colleague uses Claude Platform directly and says the sealed data is kept for up to 28 days there. Is the number different for us?*

The number is the same. On Claude Models on Google Cloud (Anthropic managed), Sealed Safety Data stays in your bucket for a retention period of up to 28 days, counted from when you send the request. Sealed Safety Data covers prompts, responses, and model reasoning, all encrypted in Anthropic's format. Enterprise Frontier Safeguards (EFS), a beta feature, requires customer-owned storage for it, so the data sits in a bucket in your own cloud account during that time.